**Two different parallel-tool prompts are floating around our team. Which one do we use?**

One's a sentence, one's a paragraph in tags. Claude API, Claude 4 and later models.

**Answer:** Both are recommended system prompts, at two strengths. The basic version is a single sentence:

```text
For maximum efficiency, whenever you need to perform multiple independent operations, invoke all relevant tools simultaneously rather than sequentially.
```

The tagged paragraph pushes harder toward parallel tool calls and is recommended if the default isn't sufficient:

```text
<use_parallel_tool_calls>
For maximum efficiency, whenever you perform multiple independent operations, invoke all relevant tools simultaneously rather than sequentially. Prioritize calling tools in parallel whenever possible. For example, when reading 3 files, run 3 tool calls in parallel to read all 3 files into context at the same time. When running multiple read-only commands like `ls` or `list_dir`, always run all of the commands in parallel. Err on the side of maximizing parallel tool calls rather than running too many tools sequentially.
</use_parallel_tool_calls>
```